Late at night, a Portuguese-speaking football fan can't work out how to open the ticket she bought for tomorrow's match, and she doubts that anyone is available to help at that hour or in her language. If she bought it on StubHub, the company's AI virtual assistant, which runs on Claude, is meant for this case. According to Anthropic's StubHub case study, the assistant supports customers in any language around the clock. It handles an increasing share of customer issues end-to-end, meaning from the first question through to the resolution. The case study names four kinds of work that it covers: tracking orders, retrieving event information, assisting with ticket access and resolving policy questions. Her problem falls under ticket access.